Someone who turns every webinar into blog and social drafts with Claude Cowork will want instructions, memory, and scheduled runs to stay attached from one webinar to the next. The way to get that is to start from the parent folder, Webinars, which sits above each webinar's own folder, and create a project from it.